`CLAUDE_CODE_ENABLE_TELEMETRY` and the `OTEL_LOG_` variables, when set to `0` in the `env` of the JSON on the Enterprise Admin Console's **Claude Code** page, are followed by Code sessions in Claude Desktop 20.24353.0 or later. Three conditions apply: the admin hasn't set `otlpEndpoint`, the session is outside SSH and WSL, and the computer's managed settings don't set the same variable.

```json
{
  "env": {"CLAUDE_CODE_ENABLE_TELEMETRY": "0"}
}
```